**We run Claude via AWS AI Factories. Service problem. Who do we contact?**

Contact AWS Support or your AWS account team. Customers who use Claude via AWS AI Factories take service issues to one of those two AWS contacts. Check first that the matter really is a service issue, because AWS AI Factories customers have a separate contact for contract matters. A question about your Anthropic agreement goes to your Anthropic account team. A problem with the service itself, like the one you have now, belongs with AWS Support or the AWS account team.